GIF animation is not used by the Claude API beyond the first frame. Anthropic's cache duration runs on Claude Sonnet 5.5, dated September 24, 2026, relied on this behavior. The triage job contained one animated GIF, and those runs sent a PNG of its first frame in its place. The GIF and the PNG counted as the same number of input tokens, so the substitution did not change the input size relative to the Claude Sonnet 5 runs.